# Worked Example: Combining Two Claude Code Settings Examples

Suppose an administrator wants Claude Code to deny the web fetch and search tools and also to run the Bash tool inside a sandbox. She opens `examples/settings` in the anthropics/claude-code repository and reads the README's comparison table.

`settings-strict.json` meets the first goal. It also disables `--dangerously-skip-permissions`, blocks plugin marketplaces, blocks hooks and permission `allow` / `ask` / `deny` rules defined by users or projects, and makes Bash require approval. Sandboxing is missing from it. `settings-lax.json` meets neither goal, since it only disables that flag and blocks marketplaces. The sandbox requirement is in `settings-bash-sandbox.json`.

Using the sandbox file alone would leave her first goal unmet. The `sandbox` property applies only to the `Bash` tool, so WebSearch and WebFetch are outside it, as are Read, Write, MCPs, hooks and internal commands.

The README suggests merging snippets from the examples, so she combines parts of the strict and sandbox files and confirms that the result is valid JSON, which settings files must be. Because the examples are community-maintained and may be incorrect, the correctness of the merged file is her responsibility. She follows the README's recommendation to test locally before an organization-wide deployment, applying the file to one of `managed-settings.json`, `settings.json` or `settings.local.json`.

For distribution as enterprise-managed policy, she turns to `examples/mdm`. That folder holds the deployment templates for Jamf, Iru (Kandji), Intune and Group Policy.